**`permission_denials` in `claude -p` JSON output**

`permission_denials` is a field in the JSON output of `claude -p` in Claude Code. Version 2.1.359, dated January 5, 2027, extended it to cover network blocks by the sandbox: the field began to list each site that the sandbox blocked and that nobody could be asked about. Both conditions define the new entries, namely a block by the sandbox and no person available to answer a prompt about the site.